The Claude Console has two different relationships to HIPAA readiness, Anthropic's arrangement for handling protected health information (PHI) on the Claude API. As a settings interface, the Console is a supported place to enable HIPAA readiness for an organization. As a place to process data, it is excluded: usage through the Console interface is not covered, so processing PHI there falls outside the arrangement even for an organization that turned it on from Console settings.